**Opting out of claude.ai MCP servers**

To keep claude.ai MCP servers from being made available in Claude Code, a user sets the environment variable `ENABLE_CLAUDEAI_MCP_SERVERS=false`. People who work in several git worktrees of one repository got a separate change at the same time: those worktrees began sharing project configs and auto memory, the context that Claude saves automatically. Both changes shipped in Claude Code version 2.1.63.